**I want to attach a Bundle to a group DM. The UI refuses because of read-only mode, and I can't find a Claude Tag API call for it. What am I missing?**

There is no call to find. The Claude Tag API (beta, Claude Enterprise only) can't attach a Bundle to a group direct message, whether read-only mode is on or off. An organization owner has to turn read-only mode off first, and then the change can be made by hand.

Other examples of the same gap are disconnecting a workspace or Grid, and making a refused setting change on the Slack defaults (Claude Tag's **Slack** page in claude.ai). Remember that while the mode is off, people can replace any setting or Bundle attachment.